A logistics dashboard calls Claude for one freight company through a client that attaches every credential it finds. Most requests succeed, but calls to the Models endpoints are sometimes refused. Inspecting the traffic, the developer sees both an API key and the freight company's access token on the same request.

That access token belongs to Linked billing, in the Claude Platform OAuth beta: an OAuth credential that can bill only one linked customer. Some clients can send it together with an API key. When both arrive, the key wins and the Claude API authenticates with it. The exception is the Models endpoints, where the request can be refused.

The successful calls were therefore using the key. To use the customer's credential, send the token as a bearer token in the `Authorization` header, send no `x-api-key` header, and unset `ANTHROPIC_API_KEY`.